A group in Claude Enterprise is the link between members and custom roles. Groups do not belong to an individual Claude Enterprise organization, the kind for using Claude apps such as claude.ai. They belong to the parent organization, which a company with Claude Enterprise normally has and which holds its linked organizations. Each member also has one Claude Enterprise organization role, such as user.